Orion's plugin for Claude for Financial Advisors brings a firm's portfolio and CRM (customer relationship management) data into meeting prep, follow-up drafts and pipeline review, according to Orion's quote in Anthropic's announcement of the product. Orion said all of this happens within the firm's existing permissions and controls. It added that the technology handles more of the preparation in the background so the advisor can stay focused on the client and the conversation.